Data engineer Sunita has written a separate loader for each kind of Claude Platform change she tracks, and the duplicated code is growing. She wants one table layout that fits events about credential stores, notification targets and workspaces alike.

The platform vault, webhook endpoint and workspace activity objects returned by the Claude Compliance API's `GET /v1/compliance/activities` share a common core. Each includes an `actor`, which is an `APIActor`, `UserActor`, `UnauthenticatedUserActor` or one of 9 more actor types. Each also has the optional fields `type`, `id`, `created_at`, `organization_id` and `organization_uuid`, and the two organization fields may be null.

Sunita can make those her shared columns, allow the optional ones to be empty, and handle any of the actor types. Type-specific fields, such as `vault_id` on `platform_vault_deleted` or `webhook_endpoint_id` on `platform_webhook_endpoint_deleted`, go in extra columns.